**Q: I moved our Claude API calls from the `limited` sandbox to our backend. Can I close the migration ticket?**

Not yet. Moving the calls is the fourth of six steps in the Claude Managed Agents (beta) migration:

1. Locate the keys, plus the sandbox code that uses them.
2. Work out which organization owns each key.
3. Write down the calls that have to move.
4. Move those calls out of the sandbox.
5. Remove API keys owned by other organizations from every place you searched in step 1.
6. Run the step 1 search again.

Steps 5 and 6 remain for you. The final search should confirm two things: no sandbox code makes a call from your list, and no API key belonging to another organization is left.